A news-digest publisher wants one CI identity to stop working in its sandbox workspace while it continues everywhere else. A developer runs `terraform destroy` on the resource that links the federation rule to the sandbox, and the rule is still enabled there.

In the Anthropic Terraform provider, that link is `anthropic_federation_rule_workspace`. Destroying it normally disables the federation rule in that one workspace. The exception is a rule with `applies_to_all_workspaces` set to `true`, which remains enabled in the workspace after the destroy.

The first thing to inspect is therefore the rule's `applies_to_all_workspaces` value. While it is `true`, removing the per-workspace resource won't shut off the sandbox. Destroying `anthropic_federation_rule` is a broader action than the developer wants, because it archives the rule permanently.